Out of habit from her text editor, Yuki keeps hitting `Shift+Up` while drafting prompts in Claude Code. Each slip changes how much reasoning Claude spends, and she has been pressing `Shift+Down` afterward to undo it. She would like those keys to leave the setting alone.

The setting is the effort level, and the keys are Claude Code's effort keyboard shortcuts. They are tied to two keybinding actions, `chat:increaseEffort` and `chat:decreaseEffort`. Turning the shortcuts off means unbinding every key listed for both actions.

Each direction has two shortcuts: `Shift+Up` and `Ctrl+X =` raise the level, while `Shift+Down` and `Ctrl+X -` lower it. Unbinding only the arrow combinations isn't a full switch-off, so Yuki clears all the keys listed under both actions. When she does want a different level, she runs `/effort`.